**Am I right that Claude's Enterprise plan keeps what Team has and adds admin and security features on top?**

Yes. Anthropic's Claude Code product page describes Enterprise as including everything in the Team plan, which is the plan that provides Claude Code (Anthropic's coding product) for every seat. Five additions are named for Enterprise: Claude Security, usage and ROI (return on investment) analytics, role-based access, spend limits, and custom data controls. An organization comparing the two plans would therefore look to Enterprise if it wants, for example, to assign access by role or to cap spending. Usage limits apply, and plans are subject to change at Anthropic's discretion.